**Q: A tool call shows 40 seconds in my Claude Code trace. How do I tell whether that was the tool running or someone sitting on the permission prompt?**

Compare three spans. In Claude Code's OpenTelemetry traces (beta), the `claude_code.tool` span names the tool in `tool_name`, and its `duration_ms` is wall-clock time that covers both the permission wait and the execution. That total can't separate the two causes on its own.

The other two spans split it up. On `claude_code.tool.blocked_on_user`, `duration_ms` is the time spent waiting for the permission decision. On `claude_code.tool.execution`, `duration_ms` is the time spent running the tool body. A large value on `blocked_on_user` points to the approval step, and a large value on `execution` points to the tool itself.